**Contents of a row from Claude Code's `telemetry` mod**

A row from Claude Code's `telemetry` mod carries what the CLI's own rows carry, gathered through the `$` interface once a session. That includes an event id, the install's device id, the signed-in account's ids, and the session's id, model, client type, entrypoint and interactivity. An `env` block adds platform, architecture, package managers and runtimes from `$.session.machine()`, terminal, shell, CI, version control, and the engine's version from `$.session.version()`, among others. The repository's remote hash sits beside the properties. Columns only the engine knows stay empty: runtime version, process memory, request betas, subscription tier and calling agent.